**Q: I want to try a different approach in Claude Code, starting from my current conversation, without messing that conversation up. I figured resuming makes a copy?**

Resuming doesn't make a copy. `claude --continue` and `claude --resume` continue the same session under the same session ID, so anything new is added to the existing conversation.

The feature you want is forking. Use the `--fork-session` flag or the `/branch` command:

```
/branch
```

A fork copies the conversation history into a new session ID and leaves the original session unchanged. You can explore the alternative in the fork, and the original conversation stays as it was.